Systematic evaluation, meaning running a prompt through an evaluation pipeline of automated tests, is the recommended way to test a prompt for a serious Claude application. The pipeline returns objective scores showing how well the prompt performs across a wide range of scenarios. With those scores, developers can iterate confidently and catch issues before they reach production.